Untrusted code running with no sandbox, and tool calls that can carry code injection, are the price of implementing code-driven tool use with little change to an application's architecture. The application describes its functions to Claude, offers a code execution tool, and executes whatever code Claude sends on the local system where those functions exist. In return the developer fully controls the environment and instructions. This alternative to Anthropic's managed programmatic tool calling on the Claude API is named client-side direct execution.